**The Sequenzy plugin for Claude only handles campaigns, correct? No transactional email, no reporting?**

That's mistaken, because campaigns are just one of seven areas named in the plugin's Claude marketplace listing. The Sequenzy plugin, which is made by Sequenzy for running Sequenzy email marketing from Claude, covers subscribers, segments, campaigns, sequences, templates, transactional email and delivery stats. Both of the things you asked about are on that list: transactional email is named directly, and delivery stats are the reporting item. The listing puts it in these words: "Run Sequenzy email marketing from Claude: subscribers, segments, campaigns, sequences, templates, transactional email and delivery stats."